**Transport rules for managed MCP servers in Claude Desktop**

Two company-provided connectors vanished from a law office's Claude Desktop installs. One was a custom server whose entry never said how to connect, and the other was the built-in GitHub connector.

Both are entries in `managedMcpServers`, whose rules changed in Claude Desktop v1.40609.0 (2026-08-27). An entry that is not a built-in server and has no `transport` needs one added:

```json
"transport": "http"
```

The values `"sse"` and `"stdio"` are the alternatives. A built-in Microsoft 365 or GitHub entry takes no `transport`, so `transport: "builtin"` is removed. The `source` field is removed as well.

After October 7, 2026, 12:00 PM Pacific Time, a non-conforming entry is rejected and the connector is unavailable until rewritten. `source` is the exception: the desktop ignores it, but a customer-run Apps Gateway refuses it.